Before writing any code for a staffing agency's headcount widget, a developer finds two credentials in the team vault. One starts with `sk-ant-admin01-`, the other with `sk-ant-api01-` and is labeled as a Compliance Access Key. The widget will read organizations, users and settings from Claude Enterprise, and she has to pick one.

The second is the right one. The Compliance API's organization directory and settings endpoints accept only Compliance Access Keys (`sk-ant-api01-...`). These keys are created in claude.ai, or at admin.claude.com if the parent organization is enrolled in Centralized Management. A call authenticated with an Admin API key (`sk-ant-admin01-...`) returns 403 Forbidden.

She sends the key in the `x-api-key` header:

```bash
curl --fail-with-body -sS \
  "https://api.anthropic.com/v1/compliance/organizations" \
  -H "x-api-key: $ANTHROPIC_COMPLIANCE_ACCESS_KEY" \
  -H "anthropic-version: 2026-10-21"
```

That call also needs the `read:compliance_org_data` scope on the key.